**All new events flunked their inclusion proofs at once, and our `axt-verify` is a few releases behind. Do I upgrade and start a fresh state file?**

Upgrade, but keep using the original state file. For the Access Transparency transparency log (beta), first copy the state file and retain that copy along with the failing output. Then run the newest release against the original `--state` path. Installing needs Go 1.27 or newer.

```bash
ORG=25f6429a-3293-49bf-afed-cb312911554b
cp /var/lib/axt-verify/$ORG.state /var/lib/axt-verify/$ORG.state.copy
go install github.com/anthropics/axt-verify/cmd/axt-verify@latest
axt-verify --org $ORG --state /var/lib/axt-verify/$ORG.state run
```

If the cause was a leaf version (an entry format) that the old release could not rebuild, the failures clear. Failures that survive the upgrade, or that appear when the newest release was already installed, are a security finding to report to your Anthropic account representative or Anthropic support.